**How do I structure a browser agent in TypeScript, cleanup included?**

*I've got a provider's browser driver. What's the idiomatic setup with the Anthropic TypeScript SDK?*

Create the driver (the object that operates the browser), run the tool runner inside `try`, and close the driver in `finally`. This example uses the beta browser toolset with `claude-opus-5-6` on the Claude API. `ExampleBrowser` and `example-browser-provider` are placeholders for your provider's real class and package.

```typescript
import Anthropic from "@anthropic-ai/sdk";
import { ExampleBrowser } from "example-browser-provider"; // made-up provider

const client = new Anthropic();
const browser = new ExampleBrowser();
try {
  const runner = client.beta.messages.toolRunner({
    model: "claude-opus-5-6",
    max_tokens: 1024,
    tools: [browser],
    messages: [{ role: "user", content: "Open example.com and tell me its heading." }]
  });
  for await (const message of runner) {
    console.log(message);
  }
} finally {
  await browser.close();
}
```

The `for await` loop reads each message from the runner. The explicit `await browser.close()` matters because the runner never closes the toolset for you.